Writing a message validator, Hugo has been copying field names by hand from blog posts and example payloads. Two of them disagree, and he needs to know which definition is authoritative.

For the Model Context Protocol (MCP), specification 2026-07-28, the answer is the TypeScript schema. It lives at `schema/2026-07-28/schema.ts` in the `modelcontextprotocol/specification` repository on GitHub and is the source of truth for every protocol message and structure.

Next to it sits `schema/2026-07-28/schema.json`, a JSON Schema version that is generated automatically from the TypeScript and intended for automated tooling. Hugo can settle the disagreement by reading `schema.ts`, then point his validation tooling at `schema.json` and retire the hand-copied definitions.